**The check that comes first in an HTTPS move**

Before anything else, compare each caller's identity at the old address and at the HTTPS address of your identity provider. A difference is a reason to halt and turn to the new archive's documentation. Self-hosted Claude Managed Agents could otherwise lock people out of what they own or give them someone else's resources, and swapping the provider or renaming the entry carries the same risk. Ownership rests on two values: the issuer entry's `name` and the subject picked by `subject_claim`.